Sending a clinic letter carries legal consequences for the client, and it may amount to legal advice or to communication made on the client's behalf. For that reason a law student must not send one without supervisor approval, and a licensed supervising attorney first reviews it, edits it and signs off. This warning is stated in the client-letter skill, part of the legal-clinic plugin in Anthropic's claude-for-legal repository, which calls what it produces a student draft for attorney review rather than a final letter.